`budget_tokens` belongs to manual extended thinking, the Claude API's legacy thinking mechanism, set as `thinking: {"type": "enabled", "budget_tokens": N}` on models that support it, such as Claude Haiku 4.5 and Claude Sonnet 4.6. The value is a target for how many tokens go to thinking and is not a strict cap. It covers the full thinking, as opposed to the summary returned in the response. It must be less than `max_tokens`, leaving room for the response, unless interleaved thinking is in use.